Working Group (WG) sponsorship is one of two ways to bring a SEP, a Model Context Protocol (MCP) proposal, to formal review under SEP-3398 (accepted 2026-10-14). The proposal is developed in a publicly readable repository or fork that the WG designates, and it gains approval through the existing WG decision-making process. The WG lead records the decision along with unresolved concerns and submits the ready SEP to the SEP review queue at https://voting.modelcontextprotocol.io/p/seps.